**Three customers, three outcomes for one mark**

Imagine a platform on Claude Platform that reviews three Enterprise Frontier Safeguards (EFS) customers in one week. Each user profile carries an eligibility mark, and that single mark serves both EFS and zero data retention (ZDR). What happens to it depends on whether ZDR is in the customer's future.

**Customer A is switching from EFS to ZDR.** The platform leaves the mark alone. Its only job is routing: A's requests go to the workspace for ZDR traffic, provided the rules for stopping ZDR don't apply, and each request still includes A's user profile ID.

**Customer B is dropping EFS and won't be served with ZDR.** B's profile stays, so the platform follows a three-part sequence. The traffic moves off EFS first, the mark comes off second, and the platform finally retrieves the profile to look at `programs.efs`.

**Customer C keeps ZDR, and the platform needs to replace C's user profile.** The default is against this: a profile shouldn't change while the platform still serves the customer. A replacement that is needed has to fit within the limit on changes. Order matters as well, because deleting a profile takes its mark with it. C moves to a new, approved user profile first, and the old one is deleted afterward.

| Customer | ZDR afterward? | Mark |
|---|---|---|
| A | Yes | Kept |
| B | No | Removed after traffic moves |
| C | Yes | Lost on delete, so C moves to a new, approved profile first |